**npm 12 says Claude Code installed fine, but it doesn't run**

*I've used npm for years and postinstall scripts always run unless you opt out. So why did my global Claude Code update on npm 12 finish cleanly and leave me with `Error: claude native binary not installed.`?*

That default changed: npm 12 and later skip install scripts by default. When you install or update Claude Code with npm 12, npm completes without running the postinstall step, and that step is what puts the native binary in place of the placeholder `claude` script.

For a global install, close Claude Code and reinstall the latest version with the script allowed:

```bash
npm i -g @anthropic-ai/claude-code --allow-scripts=@anthropic-ai/claude-code
```

If your organization restricts install scripts, ask before running this command.